Widening or narrowing the set of bash commands available to the agent is one of the customizations documented for the Autonomous Coding Agent Demo, a harness in anthropics/claude-quickstarts for long-running autonomous coding with the Claude Agent SDK. Because a security hook blocks every command outside the demo's allowlist, the permitted set is altered by editing the list itself. A developer opens `security.py` and either adds an entry to, or deletes one from, `ALLOWED_COMMANDS`.